Asking Claude to refine its summary of a long text means sending that long text to the Claude API a second time as part of the conversation. If nothing was saved from the first request, every preprocessing step (tokenizing the prompt, creating embeddings for the tokens, adding context) runs again on material handled only moments before. That duplicated effort is waste, because the earlier results could have been reused. Eliminating it is the purpose of prompt caching.